**Wiring up a policy program, and removing it later**

Rafael has written a program that calculates Claude Code rules for his university lab's machines. He wants it to get five seconds to answer and to run again every five minutes, and he wants a clean way to back out after the trial.

He configures the Claude Code managed setting `policyHelper`, which runs an executable that computes managed settings. It is an object with three fields: `path`, `timeoutMs`, and `refreshIntervalMs`. In `managed-settings.json`:

```json
{
  "policyHelper": {
    "path": "/usr/local/bin/claude-policy",
    "timeoutMs": 5000,
    "refreshIntervalMs": 300000
  }
}
```

Both numbers are milliseconds: `5000` is the 5-second timeout and `300000` is the five-minute interval. The key is unset by default, so no helper runs until an administrator adds it. To turn the helper off, Rafael removes the `policyHelper` key from the source that sets it.